Work on a Model Context Protocol specification release starts eight calendar months ahead of the date targeted for it. Two months go to planning, after which the Core Maintainers review proposals within a defined window, and the release then stabilizes until it is published. This sequence of planning, review and stabilization is the eight-month release cycle established by SEP-3398, "Release Cycle Updates," accepted 2026-10-14.